A developer at an energy company left his laptop on a train, and Yuki from the identity team needs the sign-in saved on it to stop working. Nobody can run `claude auth logout` on a machine that is missing.

The company had allowed Claude Code in the terminal to sign in with the browser in place of the Entra broker, the operating system's Microsoft sign-in component, so a refresh token may be stored on the laptop. Turning off **Allow Claude Code to sign in with the browser instead of the Entra broker** wouldn't help, because that revokes nothing. Yuki instead revokes the developer's sessions in Microsoft Entra, which stops stored refresh tokens from working. She warns him about the side effects first: his other Microsoft sign-ins end too, and Claude Desktop asks him to sign in again.